**Q: Which Rust SDK methods manage connector request blocks? I see no `create`.**

The `POST` method is called `set`. In the Anthropic Rust SDK, the beta accessor `client.beta().organization().connector_request_blocks()` has four methods, and three of them share the path `/v1/organizations/connector_request_blocks/{directory_connector_id}`:

- `set(ConnectorRequestBlockSetParams)` sends `POST` and returns `BetaConnectorRequestBlock`.
- `retrieve(ConnectorRequestBlockRetrieveParams)` sends `GET` and returns `BetaConnectorRequestBlock`.
- `delete(ConnectorRequestBlockDeleteParams)` sends `DELETE` and returns `BetaDeletedConnectorRequestBlock`.

The fourth, `list(ConnectorRequestBlockListParams)`, sends `GET /v1/organizations/connector_request_blocks` and returns `Page<BetaConnectorRequestBlock>`. The accessor comes directly after `organization()` and is separate from `connector_requests()`.

```rust
// params: ConnectorRequestBlockSetParams
client.beta().organization().connector_request_blocks().set(params).await
```